**Data you collect and data Anthropic retains**

Records of Claude activity reach an organization in two ways. Some are streamed to the organization's own systems as events occur, and others are held by Anthropic and retrieved later.

OpenTelemetry (OTEL) logging for Cowork, and monitoring for Claude Code, belong to the first kind: they send per-event telemetry to infrastructure that you run while the activity is happening. The Compliance API belongs to the second: it lets you fetch retained per-session transcripts after the fact. OTEL is able to capture prompts and responses, yet Anthropic recommends the Compliance API for retrieving the content of Cowork and Claude Code sessions. Because both carry the same organization and user identifiers, their records can be joined.

Retained data has edges. The Activity Feed, the Compliance API's log of who did what and when, holds 6 years of activity and makes new events queryable within 1 minute, but it starts no earlier than the moment the organization first enabled the Compliance API. Earlier activity is not backfilled. Organizations enrolled in Access Transparency see an exception, since those events are recorded even while the Compliance API is off and may predate enablement. Chat, file, and project content runs on a separate rule, the organization's configured retention (indefinite by default), unless a user deletes it sooner.

Two gaps remain. Session transcripts hold no token usage, cost, or latency; token usage and cost come from the Claude Enterprise Analytics API. Claude Console workloads and API-key-authenticated Claude API workloads yield only administrative and resource events, without prompts or responses, apart from a flagged message that the Safety Cases API returns.